**Q: We call Claude through Amazon Bedrock. I assumed any Bedrock customer with CVP approval could just enable it. Is there a catch?**

There is one prerequisite. On Amazon Bedrock, turning on access to Anthropic's Cyber Verification Program (CVP) requires a data retention exemption that covers CVP. The same condition applies to applying for CVP with a Bedrock account in the first place.

If you have that exemption, activation takes three steps:

1. Link your account through the Verification Portal.
2. Open the Cyber Verification Program page in the portal.
3. Under "Access on linked accounts," turn on your tier, such as Defense Access.